A platform engineer at a games studio wants to change how long a connected app stays signed in for colleagues using Claude. He has clicked through the connector's setup steps twice looking for a duration field.

Under Enterprise-managed auth, the model on Claude's Team and Enterprise plans in which an admin authorizes a connector once for the organization, token lifetimes and lifecycle are managed by the connected authorization server. With IdP-managed auth, which is generally available, the organization's identity provider (IdP) manages them as well. With Claude-issued auth, which is in beta and needs no identity provider, the connected authorization server is the place to look. These lifetimes have a practical effect, because existing sessions end when the connector's access token expires or is revoked.